**Can I cache the `auto` verdict per tool? If bash was allowed once, it stays allowed, right?**

It doesn't carry over. The `auto` permission policy in Claude Managed Agents (beta) works call by call: before each one runs, the server evaluates it using context such as the tool, the call's input, the agent's earlier calls, and your intent, meaning what you asked for. The same tool can therefore be allowed at one point and paused or denied at another.

A call the server determines to be safe goes ahead as it would under `always_allow`. One it can't reach a determination on waits for your approval, as under `always_ask`. A high-risk call is denied. Read `evaluated_permission` on each tool-use event instead of reusing a past result.